When the goal is to confirm quickly that events flow through a Zoom Team Chat or chatbot integration, the sample with the fastest setup is the one to choose, and it also makes signature verification easy to review. The trade-off is that state usually lives only in memory. In the Team Chat sample comparison of the partner-built Zoom plugin (in Anthropic's knowledge-work-plugins GitHub repository), the shape with this profile is the minimal webhook bot.